Dmitri, a cloud engineer, created his team's workspace in `us-west-2` and told his manager that model processing for their desktop Claude app therefore happens in the United States. The region alone doesn't establish that.

For Claude Desktop on 3P (Claude Desktop configured with a third-party inference provider) connected to Claude Platform on AWS, the workspace's AWS region only determines which address the app calls. It does not decide where inference, the actual running of the model, takes place.

A separate workspace setting controls that: the default inference geography. To hold inference in the United States, Dmitri makes two changes on the workspace. He sets the default inference geography to `us`, and he allows only `us`. This applies to Claude 4.6 and later models. An organization that needs AWS to be the sole data processor should use Amazon Bedrock instead.